**Q: I'd like to see sentry-autofix work before pointing it at my real codebase. Is there something I can test it on?**

The sentry-autofix quickstart, a Claude Managed Agents project in anthropics/claude-quickstarts that fixes Sentry errors with a pull request, includes a sample for this purpose in `demo-app/`. It is a small Express checkout service with a real bug: any cart without a coupon code returns a 500. The quickstart's `CLAUDE.md` walkthrough covers publishing `demo-app/` to a repository of your own and connecting it to Sentry, so the agent has an actual error to reproduce with a failing test and fix.